Tracked IP assets are kept in a register file at `~/.claude/plugins/config/claude-for-legal/ip-legal/portfolio.yaml`. Four arguments control what is done with that file: `--report [--days N]`, `--add`, `--update` and `--audit`. All four are passed to one command, `/ip-legal:portfolio`, which invokes the portfolio skill of the ip-legal (IP Counsel) plugin in Anthropic's claude-for-legal GitHub repository. Adding an asset looks like this:

```
/ip-legal:portfolio --add
```